No base64 string or Files API upload is needed when the image has an online address. A Python program using the Anthropic SDK can list the link first and the question second in the user message, as in this request to `claude-opus-5-6`:

```python
import anthropic

content = [
    {
        "type": "image",
        "source": {
            "type": "url",
            "url": "https://platform.claude.com/docs/images/vision-example.jpg",
        },
    },
    {"type": "text", "text": "Describe this image."},
]

client = anthropic.Anthropic()
message = client.messages.create(
    model="claude-opus-5-6",
    max_tokens=1024,
    messages=[{"role": "user", "content": content}],
)
print(message)
```

This is the URL image source of the Claude Messages API. It is unavailable on Claude Models on Google Cloud (Google managed) and Amazon Bedrock, where images must be base64-encoded.